Getting a parameter value into the wording of a Model Context Protocol (MCP) prompt can be done with a plain Python f-string. Inside a FastMCP prompt function, a placeholder like `{doc_id}` is replaced by the value of the function's `doc_id` argument. The finished string is then handed back as a user message by passing it to `base.UserMessage` and returning it in a list; `base` is imported from `mcp.server.fastmcp.prompts`.

```python
prompt = f"""
The id of the document you need to reformat is:

{doc_id}
"""
return [base.UserMessage(prompt)]
```